The Smartling plugin in the Claude marketplace is an MCP server. It brings the translation and localization tools of Smartling, a cloud-based translation management platform, directly into an AI assistant. According to the plugin's listing, a user who adds it can translate content from the assistant and can also manage Smartling projects, jobs and quality issues there.